A shell command sits in the middle of a PHP beekeeping-records app. It posts to an undocumented Claude API endpoint with a query string, a custom header and a small body, and it has no retry logic of its own.

The `request` method on the Anthropic PHP SDK client replaces it. Each piece of the shell command maps to a named argument: the HTTP verb to `method`, the endpoint to `path`, and the query string, headers and payload to the arrays `query`, `headers` and `body`.

```php
$client = new Client();

$response = $client->request(
    method: 'post',
    path: '/undocumented/endpoint',
    query: ['dog' => 'woof'],
    headers: ['useful-header' => 'interesting-value'],
    body: ['hello' => 'world']
);
```

The values shown are placeholders for the app's real ones. Because the call goes through the client, it keeps authentication, retries and other client features.